An intern cloned a finance chat demo onto a fresh machine, installed the packages and started it. The server printed `No agent configured` as it booted.

In the copilot-kit-ag-ui quickstart (anthropics/claude-quickstarts), the server needs the IDs of its Claude Managed Agent and cloud environment. It loads them from `claude-lock.json`, or from three environment variables when that lockfile is absent. The error means both are missing: `ant apply agents environments` has not been run in this directory, so there is no `claude-lock.json` there, and `ANTHROPIC_ENVIRONMENT_ID`, `ANTHROPIC_AGENT_ID` and `ANTHROPIC_AGENT_VERSION` are not set. Provisioning from the quickstart directory writes the lockfile:

```sh
ant apply agents environments
npm run dev
```

Setting the three ID variables is the other way to supply the IDs.